**Q:** When my srt config gets huge on Linux, the mounts go through a temp file. Could a sandboxed process swap that file before it's used?

**A:** No. When an Anthropic Sandbox Runtime (srt) profile won't fit the command line, its mounts reach bubblewrap through an unnamed `O_TMPFILE` file. With no name, nothing can replace it between the wrap and the execution: not a sandboxed command, not another same-user sandbox with tmpdir writable, not a rename of a directory above `TMPDIR`. Each sandbox the library starts has its own PID namespace and a fresh `/proc`, so none can reach `/proc/<wrapping pid>`. One case is not covered: a same-user process outside any sandbox can read a pending profile through `/proc`. That process can already read the wrapping process's memory, so it gains nothing new.